**Q: If someone hands me a short Operations page from Claude for Manufacturing's morning-plant-pulse skill, how can I tell which run it came from and where its numbers are kept?**

Read the top and the bottom of the page. The header shows the site, the production day and the generated time, along with this line: "Generated from the morning-plant-pulse run of <date>. Read-only, nothing written to any system." That identifies the run by its date and states that nothing was written to any system. The footer, the ninth and final part of the page, says where the figures live, gives their row counts, and carries the placement line.